One of two models being compared for a code-migration tool on the Claude API rewrites whole source files, while the other returns short patches. The first shows a cluster of zeros in the eval. The logs reveal that the scoring script timed out on its biggest outputs, and a catch-all handler recorded each timeout as a fail.

The grader, the function that turns an output into a score, must handle the longest output that a model might produce. It cannot truncate that output, time out on it or crash. The developer should size it for the largest plausible file rewrite, not the typical one.

When a grader does crash, the event says nothing about the model's answer. Record the row as:

```
status: error
```

Such a row is not counted as a model failure, so the grader's breakdown is not charged to the model that writes longer outputs.